**`first_id` and `last_id` as cursors**

`last_id` and `first_id` in the response of the Claude API's beta List Users endpoint, `GET /v1/organizations/users`, are ready-made pagination cursors. `last_id` is the last ID in the `data` list and can be sent as `after_id` to fetch the next page. `first_id` is the first ID in `data` and can be sent as `before_id` to fetch the previous page. Here `LAST_ID` holds the `last_id` of an earlier response:

```bash
curl "https://api.anthropic.com/v1/organizations/users?after_id=$LAST_ID" \
    -H 'anthropic-version: 2026-10-21' \
    -H "Authorization: Bearer $ANTHROPIC_API_KEY"
```